**What does "redact" actually take out of a memory version, and what stays?**

The content goes and the record stays. In a Claude Managed Agents memory store (beta), each change to a memory produces an immutable memory version with an ID starting `memver_`. Redacting a historical version scrubs its content while preserving the audit trail of who did what and when. That combination is why redaction suits compliance workflows such as removing leaked secrets or PII, or fulfilling user deletion requests.

One kind of version is off limits: the current head of a live memory, meaning the latest version of a memory that still exists. To redact it, first make it historical by writing a new version or deleting the memory.